**Bundle credentials in Claude Tag, and what reading one returns**

In Claude Tag, a Bundle can hold secrets for outside services. Each such secret is a Bundle credential, which the Claude API represents as a `BetaClaudeTagBundleCredential` object. When a session sends a request to the outside service, Claude Tag adds the credential to that request. The session itself is not given the secret.

The Claude Tag organization API, which is in beta, has a Get Bundle Credential endpoint that reads a single credential:

```
GET /v1/organizations/claude_tag/bundles/{bundle_id}/credentials/{credential_id}
```

Two string path parameters identify the record. The first, `bundle_id`, names the Bundle and begins with `capp_`. The second, `credential_id`, names the credential and begins with `apc_`. The prefixes let a reader tell the two identifiers apart: `capp_011CZkZjLP1cWxj5EtMmdgbq` is a Bundle, and `apc_01SvpyRQK3nN6eH9uhRA7n1q` is a credential.

Reading a credential does not reveal it, because this endpoint returns no secret. The `auth` object of an example response shows what comes back instead:

```json
{
  "headers": [
    {
      "name": "Authorization"
    }
  ],
  "type": "bearer"
}
```

From this object a caller learns that the auth type is `bearer` and that the header is named `Authorization`. The header entry has a name and no value, so the token is absent.

The secret is therefore withheld in two places. A session using the outside service does not receive it, and a caller of Get Bundle Credential receives a description of the credential without it. Someone who needs the value itself cannot get it from this endpoint.